Guarantees on retention, training use and subprocessor handling differ across Team, Enterprise, Work, Education and individual Claude accounts, so a law school clinic is told to check which ones apply to its own account. A related check covers privileged and confidential material, including storage location for outputs, retention period, who can access it, the effect of student turnover on that access, and what may be pasted into a session. Both checks are preconditions for real client work in the README of Anthropic's Claude for Law School Clinics plugin.